**After adding an RBAC group filter, my adoption rates from Claude's analytics summaries all came back null. What did I break?**

Nothing is broken. When a response from the Claude API's Get Activity Summaries endpoint (`GET /v1/organizations/analytics/summaries`, Claude Enterprise plan, `read:analytics` scope) is scoped with `filter[]=rbac_group_id:{id}`, these five fields are null:

- `assigned_seat_count`
- `pending_invite_count`
- `daily_adoption_rate`
- `weekly_adoption_rate`
- `monthly_adoption_rate`

Seats and invitations are organization-wide figures, and seat assignment has no equivalent at the group level. The three adoption rates are calculated from the seat count, so they go null along with it. Remove the group filter when you need seat, invite or adoption values for the organization.